A podcast producer has rewritten the summary line for his show-notes instructions twice, and Claude still doesn't pick them up on its own. He wants to know what the line is missing instead of guessing again.

For a skill that doesn't trigger, meaning that it never loads automatically, Anthropic's "The Complete Guide to Building Skills for Claude" gives a debugging approach: ask Claude directly.

```
When would you use the [skill name] skill?
```

The producer puts his skill's name in place of the brackets. According to the guide, Claude will quote the description back, the description being the `description` field in the skill's SKILL.md file. The author then adjusts it based on what's missing. If the quoted text contains none of the phrases that he would actually say when asking for show notes, those phrases are what he adds.